`effort`, nested under `output_config` in a Claude API request, sets how deeply Claude reasons under adaptive thinking, which Claude 4.6 and later models and Claude Mythos Preview support. Java and PHP write it `outputConfig.effort`; C# and Go write `OutputConfig.Effort`. A Python SDK example:

```python
output_config={"effort": "high"}
```

When migrating from extended thinking, don't translate the former `budget_tokens` number into a level. Begin with the recommended effort levels, then compare levels using your own evaluations.